An album record might need a sub-object for its artist and a subtitle that only some albums have. With structured outputs (schema-conforming JSON from Claude) in the Claude PHP SDK, both needs are met through PHP 8 property types. The subtitle must be declared nullable, as `?string`, since any property left non-nullable becomes a required field. The sub-object comes from typing the property with a class that implements `StructuredOutputModel`.

```php
use Anthropic\Lib\Concerns\StructuredOutputModelTrait;
use Anthropic\Lib\Contracts\StructuredOutputModel;

class Artist implements StructuredOutputModel
{
    use StructuredOutputModelTrait;
    public string $name;
}

class Album implements StructuredOutputModel
{
    use StructuredOutputModelTrait;
    public ?string $subtitle;
    public Artist $artist;
}
```